**Where's the Claude Code dashboard? My manager wants to see how much our developers use it, and we get Claude through Claude Platform on AWS.**

There isn't a dedicated screen for it on Claude Platform on AWS. Claude Code usage appears in the general usage view, so that is the place to send your manager.

Two related features are missing as well. The Claude Code Analytics API is not currently available on this platform, which rules out pulling the report from that API. The Claude Code workspace with automatic rate limits isn't available either, so don't expect to find it among your workspaces or count on its limits. Both are among the exceptions to the platform's feature parity with the first-party Claude API.